Project coordinator Ravi is counting how many rules of a shipping-rate system still need a meeting. He opens the file of recorded answers and searches for "Not sure", the words he remembers from the pop-up, and no verdict matches.

The code-modernization plugin for Claude Code stores different words than it displays. When `modernize-review` asks a person about a business rule, the choice is saved in the `verdict` field of `RULE_REVIEWS.json` as one of three values:

| Option chosen | `verdict` |
|---|---|
| Right | `confirmed` |
| Wrong, or not wanted | `wrong` |
| Not sure | `discuss` |

Ravi should count the entries whose `verdict` is `discuss`, since Not sure means that the rule needs a discussion. Entries marked `confirmed` are rules judged correct and wanted.